The NSA's guidance on post-quantum cryptography (PQC) is written for National Security Systems. Michael Moore, Anthropic's Cybersecurity Lead, said it is nonetheless a good starting point for any security team. He made the point in "Seven security projects for defenders to start now," an Anthropic article dated December 18, 2026, whose seventh project is accelerating the move to PQC.